**Success status, no answer**

A call to the Claude Messages API can succeed at the HTTP level, with status 200, even though Claude declined to respond. Error handling will not catch this case, because safety classifiers report the decline through the response's `stop_reason` field. The value to look for is `refusal`. In Python, a function can test a response from the Anthropic SDK's `client.messages.create` like this:

```python
def was_declined(response):
    return response.stop_reason == "refusal"
```